**Delivery mechanisms for Claude Code managed settings**

Claude Code managed settings, the policy an organization enforces for its developers, have four delivery mechanisms: server-managed settings, MDM (mobile device management) or OS-level policy, a `managed-settings.json` file, and the Windows `HKCU` registry. Each one carries the same policy keys as a `settings.json` file, so the settings reference covers all four. A few keys are tied to particular sources, and the Scope line in a key's reference entry says which.